Marisol edits a small nonprofit's website with a coding session that runs inside the Claude desktop app. One afternoon the remote link to that session drops, yet the session on her laptop keeps working. She wonders why, since she never touched her login in a terminal.

The link is Claude Code's Remote Control, and its login depends on the program hosting the session. When the Claude desktop app or an IDE is the host, Claude Code gets its login token from that app instead of from `/login`. If claude.ai rejects the token, Claude Code asks the app for a new one. Two answers end the Remote Control session: the app is signed out, or it is now signed in to a different Claude account. Marisol should check the app's sign-in state. Her local session continues either way, only without Remote Control.